In Anthropic's current lineup, Claude Opus 5.6, Claude Sonnet 5.6 and Claude Haiku 5.5 all have a 1M-token context window, 128K max output on the synchronous Messages API, and `medium` default effort on the Claude API. Per million input / output tokens, Claude Opus 5.6 costs $4 / $20, Claude Sonnet 5.6 costs $2 / $10, and Claude Haiku 5.5 starts from $0.10 / $0.50. Thinking is adaptive and always on for the Opus and Sonnet models, whose knowledge cutoff is October 2026. Claude Haiku 5.5 has adaptive thinking, not listed as always on, and a June 2026 cutoff.